A Java tool that helps forum moderators review long batches of reported posts logs an unexpected result: the step that condenses history returned no summary, and the stop reason was `refusal`. The developer needs to know what to keep and where to find the cause.

The tool uses threshold compaction in the Claude Messages API (beta, header `compact-2026-01-12`), with `pause_after_compaction` enabled on its `compact_20260112` edit so the API stops after summarizing. If safeguards block the summary, the API still pauses and the `compaction` block has no content, which Java shows as `Optional.empty()`. The original messages must be kept when continuing.

The policy category, if there is one, appears in `stop_details`. Java and PHP call that field `stopDetails`, while C# and Go call it `StopDetails`.